**Start narrow and widen permissions later: does that work for Claude Compliance API keys?**

*My habit is to issue a minimal key, then expand it as the integration grows. I assume either key type supports that.*

Neither one does. The scopes on a Compliance Access Key (`sk-ant-api01-...`, created in claude.ai) are immutable once the key exists. A Console Admin API key (`sk-ant-admin01-...`) likewise keeps the Compliance API scopes it received at creation and never gains more.

Starting narrow is still the right approach, but growing means replacing the key. For a Compliance Access Key, create a new key with the scopes you now want, then delete the old key. Build your integration so that swapping in a new secret is easy.